**A concert listing where the opening act is optional**

Some shows have no support band, so a ticketing site's extraction schema marks that field with `nullable`. The site uses structured outputs, which shape Claude's response by a schema, and Claude Sonnet 5.6 answers with a 400 error.

With structured outputs or strict tools, most keywords that aren't part of JSON Schema return a 400 error on Claude Sonnet 5.6 and must be removed. `nullable` is replaced by an `anyOf` listing the original schema and `{"type": "null"}`.

Before:

```json
{ "type": "string", "nullable": true }
```

After:

```json
{ "anyOf": [{ "type": "string" }, { "type": "null" }] }
```

If the schema belongs to a tool, timing matters. Changing a tool's schema in a running conversation counts as an edit to earlier turns, and such edits return errors by default on Claude Sonnet 5.6.